To put readable labels on Claude spend, a bicycle manufacturer's developer sends every project ID to one lookup call and keeps a hand-edited spreadsheet for the IDs that come back empty.

A branch on the ID's prefix is the better design. Reports by project from the Usage and Cost Analytics API (beta, header `analytics-usage-cost-2026-08-24`) use two kinds of project ID:

| Prefix | Call for the name |
| --- | --- |
| `chan_` | Get Project Usage, not Get Chat Project Usage |
| `claude_proj_` | Get Chat Project Usage |

An upgraded project can be listed under both kinds, so a single project may need both calls. Gaps can remain: Get Project Usage gives no name for private, deleted or unnamed projects, and Get Chat Project Usage omits projects with no chat activity in the requested range.